Anthropic's program for comparing effort levels is a one-variable test of effort, the Claude API setting for tokens spent on a response. Each request names `claude-opus-5-6`, carries the same prompt and sets `max_tokens=16000`. Only the `effort` value moves, as this Python SDK excerpt shows:

```python
client = anthropic.Anthropic()
prompt = "Should a team of 6 engineers split a monolith into microservices?"

for effort in ("low", "medium", "high", "xhigh", "max"):
    response = client.messages.create(
        model="claude-opus-5-6",
        max_tokens=16000,
        output_config={"effort": effort},
        messages=[{"role": "user", "content": prompt}],
    )
```

Levels that a model lacks should be removed from the tuple.